**Two conditions before assuming `automatic` in an audit**

An audit that labels every Slack channel without a saved mode as "responds automatically" can be wrong. That label holds only if no person picked a mode in Slack that went unstored, and no person attached the channel to an on-call setup before Claude was first used there. The beta Claude Tag API for Claude Enterprise organizations shows such a channel with `null` in `reply_mode`, and a read of the values that apply names its source as `default`.